**Attaching a "last updated" remark to retrieved hits**

A knowledge base tool wants Claude to know when its index was refreshed, so it prepends a sentence to the list of matches it returns. On the Claude Messages API that layout fails validation: the tool's output now combines a loose text block with citable results, and that combination is forbidden there even though a user message would accept it. Moving the sentence into one of the matches fixes the error and makes the remark citable. In API terms, it becomes another text block in a `search_result` block's `content`, leaving the `tool_result` array with search results only.

```json
"content": [
  { "type": "text", "text": "Returns are accepted within 30 days." },
  { "type": "text", "text": "Index last refreshed on Monday." }
]
```